Both a mistake that got corrected and an approach that proved right are worth keeping after a run, together with the reason each mattered. Claude Fable 5 does particularly well when it has somewhere to write such lessons down and can consult them on later runs. No elaborate storage is needed, since even a Markdown file serves. In the suggested format, every lesson gets a file of its own, headed by a single summary line. A notes location of this kind is a memory system.